**Q: After some future MCP version removes Roots, is `roots/list` dead for everybody, including older deployments?**

No, access depends on which protocol version is negotiated. SEP-2577 (created 2026-04-14) describes two cases for Roots, Sampling and Logging after removal from the Model Context Protocol. An implementation that negotiates an older protocol version that includes the features still has access to them through that version's schema, so `roots/list` remains available there. An implementation that negotiates a version that has removed them no longer has access. Removal can occur only in specification versions released more than one year after the version that deprecated the features.